**Building the config matrix for a Claude latency sweep. Can I reuse one list of effort levels and thinking modes across all models?**

No, build the list per model. Each model gets every effort level it accepts, crossed with the thinking settings it accepts out of three: on, off, and up-front thinking off. Read those values from the current Models Overview, Effort Parameter and Thinking documentation.

For the model axis, include every current-generation model in the lineup that your account can call. Older models join only if your project runs one now or the user asks for them. Rows can therefore differ from model to model, and a setting that a model doesn't accept has no place in that model's rows.